**Can I send a teammate a link to my Claude Code conversation, the way I do with claude.ai chats?**

Yes. Two kinds of Claude Code session can be shared with a link: cloud sessions and Remote Control sessions. People who open the link can read the conversation. Chats on claude.ai are handled by a separate sharing feature with its own help article, "Share and unshare chats", at https://support.claude.com/en/articles/10593882-share-and-unshare-chats. Use that article when the thing you want to send is an ordinary chat. For a Claude Code session, expect your teammate to see Claude's tool calls and their results along with the messages, and read the session through before sending the link.